**Q: I've litigated patents for years and I'm curious what law sits behind the disputed-term flags in the litigation-legal plugin's `/claim-chart` skill. Does it cite anything?**

A: It does, for three of its flag categories. Terms with prosecution history (amendments, arguments, disavowals) are tied to *Phillips v. AWH Corp.*, 415 F.3d 1303 (Fed. Cir. 2005) and to *Festo* estoppel. Relative terms such as "substantially" or "about" are flagged for definiteness risk under *Nautilus, Inc. v. Biosig Instruments, Inc.*, 572 U.S. 898 (2014). Computer-implemented terms are flagged for Alice / §101 exposure, which matters for invalidity. These references appear in the claim construction check, Step 2 of the patent workflow in Anthropic's claude-for-legal repository.